**My hillclimb report says "WARNING 5 not scored". I figured failed runs count as zeros and drag the average down. Do they?**

They don't. Those attempts are never included in the means. The badge reflects the optional `errors` field on a `Variant` (one version being compared) in the hillclimb/v2 `state.json` schema. That field counts failed attempts from `errors.jsonl` plus rows with `status:truncated`, and the renderer displays them as a "WARNING N not scored" badge. Its shape is:

```ts
errors?: { total: number, by_class: { [cls]: number }, truncated: number }
```

`by_class` maps each error class to a number, alongside the `total` and `truncated` counts. Since the means cover only scored rows, read the badge together with the averages when you compare variants.